**Claude Code cloud sessions and remote control on existing roles**

Claude Code cloud sessions and Claude Code remote control are both turned on for Claude Enterprise custom roles that already granted Claude Code, so users' access doesn't change. Cloud sessions lets members run Claude Code in the cloud. Remote control lets them control Claude Code sessions on their own computer from claude.ai/code or Claude Mobile, and it requires cloud sessions. To restrict either one, turn it off under Claude Code on the role's Capabilities tab.